# Worked example: testing a Claude Code channel that you are building

Priya is writing a custom channel, an MCP server that pushes deploy alerts into her open Claude Code session. She has packaged it as the plugin `deploy-alerts` in the marketplace `acme-corp-plugins`.

Her first attempt uses the ordinary flag:

```bash
claude --channels plugin:deploy-alerts@acme-corp-plugins
```

Claude Code starts, the channel doesn't register, and the startup notice explains why. While channels are in research preview, `--channels` takes only plugins on the effective allowlist. By default that is the list Anthropic maintains, with the channel plugins in claude-plugins-official as the approved set. If an admin has set `allowedChannelPlugins` in managed settings, the organization's list applies instead. Priya's plugin is on neither.

For a channel under development, she switches to the development flag:

```bash
claude --dangerously-load-development-channels plugin:deploy-alerts@acme-corp-plugins
```

The flag accepts two forms, `plugin:<name>@<marketplace>` and `server:<name>`.

Priya checks `claude --help` and finds neither flag there. Both are unlisted during the preview, and both function. She also notes in her README that the `--channels` syntax and the protocol contract may change.

Her Team-plan admin has set `channelsEnabled` to `true` and `allowedChannelPlugins` to an empty array. That blocks all plugins from the allowlist, but the development flag can bypass the block for local testing, so her test runs. Had the admin left `channelsEnabled` unset, the development flag would have been blocked as well, as it is for Team, Enterprise, and Console sign-ins in that configuration.